**Decision guide: which control changes the models in Claude Desktop for Claude for Government users?**

Administrators who run Claude Desktop against Claude for Government have three things they could touch when the model list needs attention: the device's configuration profile, seat tiers, and the installed app version. The configuration profile is what a device management system pushes to give the app its bootstrap address, the setting that says where to reach Claude for Government. A seat tier is the Claude for Government control for model access.

**A group of users should gain or lose access to a model.** Use seat tiers. Model access is governed there, and editing the device profile is not the way to grant or remove it. Every user needs a seat tier that has at least one model enabled.

**A new model has been released, or an old one has been retired.** Leave the profile alone. The model picker in Claude Desktop reflects new and retired models with no profile change.

**A new model depends on a newer app.** Update Claude Desktop. This is the exception to keep in mind: a model can need a newer version of the app, so device work may still be required even though the profile stays the same.

**A setting was just edited in the portal.** Schedule no deployment for it. Configuration changes made in the Claude for Government portal do not have to be pushed to devices, because the app checks for them itself.